Delivery from a CDN is what the Canopy app's build output is tuned for, using code splitting and minification. The static build comes from Vite, with Tailwind CSS v4 added through the `@tailwindcss/vite` plugin and client-side routing configured in React Router. Debugging relies on source maps, which production builds may leave out. These settings are the build configuration prerequisites of the Canopy build plan, a project specification in the archived anthropics/riv2025-long-horizon-coding-agent-demo repository.